Claude for Government Web is the retired web app that agencies used before moving to Claude Desktop connected to Claude for Government. When a legal hold or a records request covers activity in that web app, the agency's route is its Anthropic representative. Administrators cannot export users' web app conversations themselves, and the import that each user runs is not a complete record, since it leaves some data out.